**Our client adds `resumption-2026-10-08` only to calls that carry a resumption token. Ordinary follow-up messages go out without it. Is that fine once a fallback has happened?**

No, that logic has to change. `resumption-2026-10-08` is the beta header for Resumable Messages on the Claude API, and after a fallback it has to stay on later requests. A fallback here means that Claude refused a turn and another model took it over, through a retry with the resumption token or through server-side fallback, leaving a `fallback` block in the content.

From that point, keep the header on the requests that follow, including plain follow-ups with no token. Those requests also send back every complete block as it was received.